# Review: a draft Claude Tag runbook

A colleague drafted a runbook for Claude Tag, the Team and Enterprise product that brings Claude into Slack channels. These review comments correct five lines.

> "Verify from the admin page, and run every check."

Verification takes place in Slack, in a channel Claude joined at launch or any other channel of the paired workspace. The check that Claude responds comes after launch. The connected-tool and GitHub checks are run only when they match what was connected.

> "If Claude posts 'Claude isn't on in this channel yet', the workspace is missing."

This mixes up two symptoms. A notice starting with those words means the Launch Claude Tag step is unfinished. Total silence means the channel isn't covered, and that is when to visit `claude.ai/admin-settings/claude-tag` and confirm the workspace shows on the **Channels** tab under **Claude's access**.

> "If in doubt, disconnect the workspace and pair it again."

Add a warning or remove the line. Pairing another workspace and disconnecting one are both done under **Connected workspaces** on the **Slack** page, and disconnecting permanently deletes that workspace's Claude data.

> "For an API with no credential, use the Environment setting."

The control for that case is on the page of a bundle, which is a named set of connectors, repositories, domains, plugins, and instructions. Choose **Add > Domain** under **What's in it**.

> "To let Claude open pages on a site, edit a bundle."

In an Anthropic-hosted environment, opening pages on a site is handled by **Environment** on the **Advanced** tab, found on the **Slack** page or on a workspace's or channel's page.